To measure how far AI has been adopted across an organization, one can look at active developers, at session counts, and at the way teams use skills and plugins. These adoption measures are among the learning topics of a technical webinar for teams running Claude Code at scale, offered on demand on claude.com as "How to control costs and show ROI for Claude Code on Google Cloud".